When a Code session in Claude Desktop on 3P never starts, and the organization has named its own program for starting Claude Code, that program is a place to look. It is called the corporate launcher, and it is named in Claude Code's managed settings with `processWrapper` or with `CLAUDE_CODE_PROCESS_WRAPPER` in the `env` block. Claude Desktop starts no session when it can't use that launcher. Sessions on a Windows device itself, in WSL, or on a Windows host over SSH are unaffected, because they start without a launcher.